A game modder named Kwame added Discord support to Claude Code, kept working in the same session, and found that his bot stayed silent.

Installing the Discord plugin is not enough; the session has to be restarted with a flag. The install itself is a Claude Code command, so Kwame runs `claude` to start a session and enters:

```
/plugin install discord@claude-plugins-official
```

After giving the plugin its bot token, he must exit that session and launch a new one with the channel flag:

```sh
claude --channels plugin:discord@claude-plugins-official
```

The reason is that the plugin's MCP server, the program that forwards the bot's messages to Claude, won't connect without `--channels`. Kwame's original session was started without the flag, so the server never connected.